Screenshots, test runs and a feature built according to the build plan are the work of a Claude agent, started by a Bedrock entrypoint once it has cloned the repo. That entrypoint is reached when AWS Bedrock AgentCore is invoked for an approved GitHub issue. The invocation comes, after a lock is acquired, from the agent builder workflow in the archived Long-Horizon Coding Agent Demo.